**Q: I'm a home care worker and just heard about Ask Aya. What else was NDWA thinking of adding for everyday work?**

In a Q&A with Anthropic, Alistair Stephenson said the National Domestic Workers Alliance (NDWA) was exploring a broader set of features meant to benefit care workers in the day-to-day reality of their work. Stephenson, NDWA's Chief Strategy and Impact Officer, listed tools for documenting hours, understanding pay, preparing for hard conversations, contracts, benefits navigation, career growth, and on-the-job decision support. These were described as features under exploration when the conversation took place. Ask Aya itself is NDWA's AI support system, built on Claude to help domestic workers navigate hard workplace moments and advocate for themselves.